**Q: My understanding is that Claude Code stopped asking for approval on simple skills, the ones that don't bring any extra permissions or hooks. Is that right?**

Yes. Claude Code 2.1.19 changed skills without additional permissions or hooks to be allowed without requiring approval. The condition is part of the change: the 2.1.19 changelog entry covers only skills that have no additional permissions and no hooks. It does not extend the approval-free treatment to a skill that comes with extra permissions or with hooks, so it should not be read as removing approval for every skill in Claude Code.